**Letting Claude use PowerShell while Bash is denied in Claude Code**

Suppose you want Claude Code on Windows to run shell commands through PowerShell and have denied the whole Bash tool with `--disallowedTools Bash` or a bare `Bash` rule. With Git Bash installed, the denial on its own leaves Claude without either shell. One variable, defined in a settings file's `env` block or in your environment, keeps PowerShell available next to the deny rule: give `CLAUDE_CODE_USE_POWERSHELL_TOOL` the value `1`.